**A streamed, high-effort request with a fixed system prompt**

An orchestrator that works at `xhigh` effort, may produce up to 64000 tokens, and waits at most 600 seconds per request is configured in a single call in Anthropic's orchestration mode example (Claude Platform, Python SDK). It offers two tools, the custom Workflow fan-out tool and bash. Mode switches arrive inside `messages` as mid-conversation system messages, where supported by the model and platform, so the top-level prompt stays constant and the cached prefix survives. The call is `client.messages.stream`, read with `stream.get_final_message()`.

```python
with client.messages.stream(
    model="claude-opus-5-6",
    max_tokens=64000,
    system=SYSTEM_PROMPT,
    output_config={"effort": "xhigh"},
    tools=[WORKFLOW_TOOL, BASH_TOOL],
    messages=messages,
    timeout=600,
) as stream:
    response = stream.get_final_message()
```